The staging AWS account at a veterinary-clinic software company was linked months ago by a contractor, who attached it to a sandbox Anthropic organization. The team now wants that account to send user profile IDs to Claude on Amazon Bedrock, using profiles held in its main Claude API organization. A user profile represents one end customer, here a clinic, so that requests can be attributed to it. When an engineer tries to link the account in the Verification Portal, the portal refuses.

This is expected. The Verification Portal refuses any AWS account or Google Cloud project that's already linked to another organization. The team can't undo the contractor's link on its own, because accounts and projects can't be unlinked by the customer. The next step is to contact the Anthropic account team and ask them to move the account to the main organization.